`permission_policy: {type: auto}` hands the judgment on each tool call to the server in Claude Managed Agents. Set in the prebuilt toolset's `default_config`, it produces one of three results: a call the server judges safe runs, a high-risk call is denied, and a call the server cannot judge is paused.

```yaml
type: agent_toolset_20260401
default_config:
  permission_policy: {type: auto}
```